**Q: On my Mac, with Claude Code installed through npm, starting a background session failed with `Error: claude native binary not installed.` It was definitely installed. What happened?**

You most likely hit a self-update window on a version before v2.1.257. While replacing the binary, npm lays down a placeholder. On a macOS npm installation, starting the background service during that window ran the placeholder, and the start failed with that error.

Claude Code v2.1.257 fixed this cause: a start during a self-update began waiting for the install instead of running the placeholder. The fix concerns npm installations on macOS and the background service used when you open or dispatch background sessions, such as from agent view (`claude agents`, in research preview).